# Who can use MCP tunnels in claude.ai

An MCP tunnel lets an organization add a private Model Context Protocol (MCP) server to claude.ai as a custom connector, so that members can use that server in their work with Claude. Three conditions decide whether an organization can use this feature, and all three must hold.

**The plan.** In claude.ai, MCP tunnels are offered on a single plan, Claude Enterprise. No other claude.ai plan includes them.

**The access grant.** An Enterprise subscription is necessary but not sufficient. An organization can use tunnels only after it gets access, and Anthropic turns the feature on for each organization separately. Nobody inside the organization can switch it on from claude.ai. The only route is a request to the Anthropic account team, which should include the organization ID shown under **Organization settings > Organization and access**. Once access is granted, an Owner (a member with the Owner or Primary Owner role) sees **Tunnels** in **Organization settings**.

**The compliance configuration.** Some compliance configurations rule tunnels out. The HIPAA configuration is one example: an organization that uses it cannot use MCP tunnels in claude.ai, even on the Enterprise plan. HIPAA is an example and not a complete list, so an organization without it should not assume that its own configuration is compatible.

These conditions describe tunnels in claude.ai. A developer who wants to use the same private server from the Messages API or Claude Managed Agents sets up a separate MCP tunnel on Claude Platform.